**Unauthenticated connection attempts to MCP servers**

An unauthenticated connection attempt is the fallback in Claude Managed Agents when no vault MCP credential matches an MCP (Model Context Protocol) server's URL. Vault credentials of type `mcp_oauth` and `static_bearer` are looked up by `mcp_server_url`. If the lookup finds nothing, the platform still tries to connect to the server, without a token. A mismatch can come from a different path, subdomain or non-default port between the credential's URL and the server's URL.